A developer at a travel-booking company plans to swap the key that her prompt-screening service uses to confirm that requests come from Anthropic. Her runbook assumes a week in which every request carries both old and new signatures.

Inference hooks, the Claude Enterprise feature that sends prompts and tool calls to your AI security server for a verdict, offer no such overlap. The signing secret is replaced by clicking **Rotate secret** under **Request signing**. An organization with no secret yet sees **Generate secret** on the same button, which creates the first one.

Rotation is an immediate cutover. The new secret is revealed once, the old one can no longer be retrieved, and no request is ever signed with both. She should copy the new value when it appears. Requests signed with the previous secret can still arrive briefly afterward.